A student building his first web project hits an ngrok error message he does not understand. He also has a leftover test setup he wants to look at and then remove. He checks whether the ngrok plugin for Claude has tools for looking things up in the documentation and for handling existing items.

The plugin's listing in the Claude marketplace shows five tools relevant to him. Three are documentation tools, all starting with `docs_`:

```
docs_search
docs_get_page
docs_get_error
```

Two are resource tools:

```
get_resource
delete_resource
```

Going by the names, `docs_get_error` is the one tied to his error message, with `docs_search` and `docs_get_page` alongside it for the documentation, while `get_resource` and `delete_resource` correspond to fetching and removing his test setup. These five are the plugin's listed tools that lack the `gw_` prefix.